After twenty minutes of clicking through settings, a craft brewery's developer still can't tell whether his company receives records of Anthropic employees viewing prompts from its Claude-based tasting-notes writer. He starts sketching a script to detect it by polling for events.

The feature is Access Transparency, available to eligible customers, and the answer comes from a person. The organization's Anthropic account representative handles three matters: confirming whether Access Transparency is enabled, taking a request for it, and discussing the use case of a platform that serves Claude to its own end users, where it is not available on request.

Polling would mislead him, because `anthropic_access` events reach the Compliance API Activity Feed only when a human at Anthropic views covered content. He should contact the representative to confirm the status or request the feature. Contract terms also cover eligibility.